A company sells invoice-parsing software to customers who host it on different clouds. One uses AWS, another Google Cloud, and a third Microsoft's platform. The lead developer needs to know whether Claude can return data in a fixed shape in each of those places.

Structured outputs with a raw JSON schema, which make Claude's response follow a plain JSON schema sent with the request, have stable status on all of these platforms:

- Claude API
- Amazon Bedrock
- Amazon Bedrock (bedrock-runtime)
- Claude Platform on AWS
- Claude Models on Google Cloud (Anthropic managed)
- Claude Models on Google Cloud (Google managed)
- Microsoft Foundry

That list covers her three customers: the AWS one through Amazon Bedrock or Claude Platform on AWS, the Google Cloud one through either management option, and the third through Microsoft Foundry.